# How to retry a skipped plugin MCP server in Claude Code without waiting

A plugin can provide a stdio MCP server, which supplies tools to the session. When a connection to that server failed less than 15 minutes earlier, Claude Code doesn't start it and shows:

```text
Skipping connection (recent failure cached; retries automatically in 15 min, or edit the plugin config to retry now)
```

This text takes the place of the original connection error. Forcing a new attempt helps either way: the server connects, or Claude Code reports the new attempt's own error.

**In an interactive session**

1. Run `/mcp`.
2. Select the server.
3. Select **Reconnect**.

**In an Agent SDK application**

Pass the server's name to the reconnect method for your language: `reconnectMcpServer()` in TypeScript, or `ClaudeSDKClient.reconnect_mcp_server()` in Python.

**For `claude -p` runs**

1. Start an interactive session that loads the same plugin. Use the same machine, the same operating system account and the same `CLAUDE_CONFIG_DIR` value as the runs.
2. Reconnect the server there from `/mcp`.
3. After it connects, start the next `claude -p` run. Claude Code tries the connection in that run.

**When you are the plugin's developer**

Change the server's `command`, `args` or `env` in the plugin's `.mcp.json` or `plugin.json`. The next session or `claude -p` run that loads the changed entry tries the connection.